# Worked example: sharing a Claude chat that used an MCP integration

Priya, a Claude user on the Max plan, asks Claude to summarize her open project tasks using an MCP (Model Context Protocol) integration. Claude makes tool calls through the integration and writes a short summary. At this point only Priya can see the chat, because Claude chats are always private by default.

She wants a friend's opinion on her priorities, so she shares the chat. That creates a snapshot of the conversation, reachable by direct link.

**What the friend sees.** Priya's question and Claude's summary are both visible, including every task name that Claude wrote into the summary. The raw data that the MCP tool calls retrieved is hidden and stays private.

**A variation with linked accounts.** Suppose a chat instead relied on Personal Finance, where Claude uses a person's linked accounts. A snapshot of that chat would show the person's messages and Claude's responses, and any figures from the accounts that appear in them would be readable. A chart or artifact that Claude produced can show up too, figures included.

**Withdrawing the link.** After the friend replies, Priya no longer needs the link. She opens Settings > Privacy, finds the Privacy settings section, and clicks "Manage" next to Shared chats, a log offered on Free, Pro, Max, and Ultra plans. She clicks "Unshare" beside the task chat, which revokes access to the last snapshot she shared of it.